Compliance API coverage of Claude Code depends on how the tool is authenticated and where it is routed. Claude Code usage that signs in with a Claude Console Developer API key is not included. Usage run through any cloud platform is excluded as well. An export built on the Compliance API will not contain Claude Code work done in either of these two ways.